A quality assurance lead is skeptical when told that AI tools speed up development. In her experience, going faster has meant cutting back on testing, and she asks whether any firm has reported both at once.

Anthropic's November 9, 2026 article described that combination in JPMorganChase's Asset & Wealth Management business. According to Anthropic, Claude Code had become part of the engineering workflow there. Teams were moving faster, and they were putting every change through more rigorous testing before it reached clients. The claim is Anthropic's account as of that date. The same article said that across JPMorganChase, thousands of automated tests and approval gates check every change, and that people stay accountable for every production change.